A script that enables many directory connectors for one Claude Enterprise organization may be slowed even while it stays inside the Admin API's request limits, because approvals that enable a connector have an additional per-organization limit. No partial work needs checking when that happens. In the beta Approve Connector Request endpoint, a `429` response means that nothing changed.